`thinking_delta` events carry the summary of Claude's reasoning in a Claude API stream when `display` is `"summarized"`. On Claude Opus 5.6 and Claude Sonnet 5.6, the events with summary text come only after a stretch in which the stream delivers no text. One such event looks like this:

```sse
event: content_block_delta
data: {"type":"content_block_delta","index":0,"delta":{"type":"thinking_delta","thinking":"Compare both orders, then add tax."}}
```

The delay is limited to the summary. Everything else in the response streams in the normal way, and that includes progress updates.